**Seer's role in sentry-autofix**

Seer is a paid add-on to Sentry that supplies the root cause analysis read by the agent in the sentry-autofix quickstart, a Claude Managed Agents example in anthropics/claude-quickstarts. The quickstart requires a Sentry organization, but it does not require Seer. Without Seer, the agent works from the stack trace alone, and it says so in the pull request.